**Can I hit the Claude API from curl with the login I already did in the ant CLI?**

*I signed in with Anthropic's `ant` command-line tool this morning. Now I want to try a few raw requests with curl. Do I have to set up something separate, or does my CLI login carry over?*

It carries over. The credentials you got from `ant auth login` also work for calling the Claude API from `curl`, or from any other HTTP client. Ask the CLI for the access token of your active profile:

```bash
ant auth print-credentials --access-token
```

Send the printed value as a bearer token in the request's `Authorization` header. If the requests will run in CI, authenticate with Workload Identity Federation there.